`view="full"` tells `client.beta.memory_stores.memories.list` to include `content` in each item it returns from a Claude Managed Agents memory store (public beta, a collection of text files that persists across sessions). Leaving `view` out gives the default, `"basic"`, which returns metadata only. This Python SDK loop, where `store` is the memory store object, prints the text of each memory it lists:

```python
for m in client.beta.memory_stores.memories.list(store.id, path_prefix="/", view="full"):
    if m.type == "memory":
        print(m.path, m.content)
```